Messages pile up at the property-management firm where Dmitri handles IT. He plans a small app that shows what is waiting in Zoom Contact Center, and later a second feature that clears old messages and sets up new places for them to land. Which permissions does each part need?

Inboxes have two classic OAuth scopes (named permissions, each tied to specific APIs) in the Zoom plugin's classic scopes reference in anthropics/knowledge-work-plugins. `contact_center_inbox:read:admin` covers listing inboxes, getting an inbox, listing an inbox's messages, listing an account's inbox messages and getting the inbox email notification list, which is enough for Dmitri's display. The cleanup feature calls for `contact_center_inbox:write:admin`. That scope covers creating an inbox, updating an inbox, deleting inboxes, updating an inbox email notification and deleting inbox messages, whether through Delete an inbox message, Delete inbox messages or Delete an inbox's messages.